During an audit, a database administrator finds a Redis deployment that every copy of a small weather service depends on. The service keeps no user data. Its developers say the store only passes users' replies to whichever copy asked the question.

That setup was the standard workaround. According to Model Context Protocol (MCP) proposal SEP-2322 (created 2026-02-03, status Final), an elicitation response, the client's answer to a server's request for information, could reach a different instance from the one handling the tool call. Before Multi Round-Trip Requests, the main way to match the two was a storage layer shared across all server instances, such as PostgreSQL, Redis or DynamoDB. The proposal calls such a layer extremely expensive and a potential single point of failure. Multi Round-Trip Requests removes the requirement through a breaking change; the current MCP specification gives the authoritative rules.